**Are "deprecated" and "retired" synonyms for Claude models?**

*I'm coloring an internal dashboard and planned to show both states in red as "dead." Fair?*

Give them different colors, because one state still serves requests and the other doesn't.

A Deprecated Claude model remains functional. Anthropic no longer recommends it and warns that it's likely to be less reliable than an Active model, the fully supported state. It suits a warning color: calls work, and migration is due before the retirement date.

A Retired model is no longer available, and requests to it fail. On the Claude API, the Messages API answers with a 404 `not_found_error`. That is the state that belongs in red.